Five things go unmentioned when Claude writes to CAISey, the assistant of CAIS: the plugin, a skill, a schema, Claude itself, and how the answer will be read. Requests for terms, disclaimers or disclosures are also ruled out. What remains is a plain, polite question of the kind an advisor would ask. Anthropic's Claude for Financial Advisors plugin gives these instructions in its file `ask-caisey.md`.